**Five misconceptions about the Claude Tag API**

**"It's part of the Claude Console."** It isn't. Claude Tag is a claude.ai product, separate from the Claude Console and from Claude Platform organizations, workspaces and API usage. The Claude Tag API is a beta for managing Claude Tag in Slack, and only Claude Enterprise organizations can use it.

**"I select my organization in the request."** No request names an organization. Whichever organization the key belongs to is the one that the request acts on.

**"`anthropic-workspace-id` narrows the call to one workspace."** The API ignores that header. Nothing in Claude Tag belongs to a Claude Platform workspace, so the header has nothing to select.

**"If every call returns `404`, I must have the wrong URL."** Look at the headers first. Without `anthropic-beta: experimental-claude-tag-2026-10-21`, every request gets a `404`, as if the endpoint didn't exist. Hand-built requests are the ones to check, because the SDKs and the `ant` command-line tool (under `ant beta:organization:claude-tag`) send `anthropic-beta` and `anthropic-version` on your behalf.

**"A key that can write can also read."** A scope is a permission attached to the Enterprise Admin API key, and the two that this API recognizes don't overlap. `write:claude_tag` grants `POST` and `DELETE` endpoints, while `GET` endpoints require `read:claude_tag`. No other scope gives access. The confusion is understandable: a key holding only `write:claude_tag` sees the changed resource in the response to its change. That response doesn't amount to read access, and a program that both lists and modifies resources needs a key with both scopes.